Legacy Zero Data Retention (ZDR) decides what happens to batches in a Claude Platform workspace that has Enterprise Frontier Safeguards (EFS) turned on. In an organization with Legacy ZDR, the EFS workspace refuses new batches. In an organization without it, EFS doesn't refuse them, but Anthropic stores their prompts and responses outside the bucket that the organization attached to the workspace.